**Frontend and backend are separate repos. One Managed Agents session each, or can they share?**

They can share a session. Claude Managed Agents (beta) accepts several `github_repository` entries in the `resources` array, the list of items attached to a session. Each entry states its own `url`, `mount_path` and `authorization_token`. In PHP:

```php
$resources = [
    [
        'type' => 'github_repository',
        'url' => 'https://github.com/org/frontend',
        'mount_path' => '/workspace/frontend',
        'authorization_token' => 'ghp_your_github_token',
    ],
    [
        'type' => 'github_repository',
        'url' => 'https://github.com/org/backend',
        'mount_path' => '/workspace/backend',
        'authorization_token' => 'ghp_your_github_token',
    ],
];
```

Pass the array as `resources: $resources` to `$client->beta->sessions->create`. The two repositories are then mounted at `/workspace/frontend` and `/workspace/backend` in the same session.